# Incident Review: The File Inventory Job After a Header Cleanup

**Summary.** A nightly job that lists our uploads through the Claude API's Files API (`/v1/files`) failed after a cleanup change removed two beta headers from our hand-written HTTP client.

**What the change did.** The Files API, Agent Skills, and the Skills API (`/v1/skills`) all left beta on the Claude API on August 19, 2026. An engineer therefore deleted `files-api-2025-04-14` and `skills-2025-10-02` from every request.

**What kept working.** Messages API requests that reference an uploaded file no longer required the Files header. Messages API requests that load Skills through the `container` parameter no longer required the Skills header.

**Cause.** On `/v1/files`, the header selected the response format. Requests that sent `files-api-2025-04-14` received the previous format, and requests without it received the current one. Our job's parser was written for the previous format.

**Immediate fix.** We restored the Files header on `/v1/files` calls only, since requests that still sent it kept working.

**Permanent fix.** We rewrote the job for the current format, which the August 19 release described as follows:

- Listing files is paginated with `page` and `next_page`.
- An `ids[]` filter narrows a list request to specific files, so the job can check only the IDs it tracks.
- Uploads accept `expires_in_seconds`, and file objects report `expires_at`. The job now sets an expiration on scratch files at upload.

**Follow-up.** A second service still sends `skills-2025-10-02`. Requests with that header continued to work unchanged after August 19, so its cleanup is scheduled as a separate change with its own tests.